Say an agent in Claude Managed Agents needs an inventory lookup that only the developer's application can perform. The lookup is offered as a custom tool, and the exchange happens through events. The request arrives as `agent.custom_tool_use`. Running the lookup straight away would skip a step, because the application is meant to inspect the event's `evaluated_permission` and proceed only if the call is allowed. Once the lookup has run, the application answers the agent with `user.custom_tool_result`.